Files named `chart_final.png` and `chart_final2.png` litter Viktor's desktop, and he no longer knows which attempt at testing his Agent Skill produced which. Agent Skills evals, the structured tests of a skill's output, use a workspace directory placed alongside the skill directory to keep results sorted.

Each pass through the full eval loop gets its own `iteration-N/` directory. Within it, every test case gets an eval directory, and that directory has `with_skill/` and `without_skill/` subdirectories for the run that used the skill and the baseline run that did not:

```
csv-analyzer/
csv-analyzer-workspace/
└── iteration-1/
    ├── eval-top-months-chart/
    │   ├── with_skill/
    │   └── without_skill/
    └── eval-clean-missing-emails/
        ├── with_skill/
        └── without_skill/
```

After Viktor edits the skill and repeats the whole loop, the new results go into `iteration-2/` inside the same workspace.